Changing an existing Claude Tag Bundle credential uses `POST /credentials/{credential_id}`, and the response holds the updated credential. Creating one uses `POST /credentials`, which returns the new credential. For reading, one credential comes from `GET /credentials/{credential_id}` and a paginated list comes from `GET /credentials`. Removal is `DELETE /credentials/{credential_id}`, whose response reports the removed ID as `bundle_credential_id`. All five paths follow `https://api.anthropic.com/v1/organizations/claude_tag/bundles/{bundle_id}` in the beta Claude Tag API for Claude Enterprise organizations.